`allowed_hosts`, the list of reachable hosts in a Claude Managed Agents (beta) cloud environment with `limited` networking, also applies to the `web_search` and `web_fetch` tools. An agent that uses only those two tools does not need `unrestricted` networking as long as its sites can be listed: they go in `allowed_hosts`. Each entry has a side effect, because a host added there is open to the sandbox as well as to the tools.